**Q: I assumed a memory store's name is just a display label. Renaming it on Bedrock can't affect my agent's file paths, right?**

It can. With Claude Managed Agents on Amazon Bedrock (beta), the name of a memory store, which is the container that holds agent memories, is used for the store's directory under `/mnt/memory/`. Once you change it by sending `name` to `POST /anthropic/v1/memory_stores/{memory_store_id}`, any session created from then on uses the new name for that directory.

Before renaming, look for prompts or scripts that hard-code the old directory under `/mnt/memory/`, since newly created sessions will use the updated name. The new value must be 1 to 255 characters with no control characters.